A departing contractor may have kept a copy of an auction house's encryption key along with a database backup. The team rotated the encryption key of its self-hosted Claude Managed Agents deployment and considered the matter closed.

One gap remains. Anyone with the earlier key and an old backup can still sign workers' tokens. The signing key is the `worker_token_key` row of the `store_config` table, and it needs replacing if you rotated the encryption key because it might have leaked.

Do this during the upgrade, right after you back up the database. Make sure that every server has stopped, then run this in your database:

```sql
DELETE FROM store_config WHERE key = 'worker_token_key';
```

The new release creates another key when it starts. If you've already upgraded, stop running work first, follow the same steps, and start the new release again.